**Q: Where does `computer_20251124` still work with the 5.2 models? We're on Microsoft Foundry.**

For Claude Fable 5.2, the one platform where that computer use tool doesn't return a 400 error is Amazon Bedrock. On every other platform, Microsoft Foundry included, a `tools` entry of type `computer_20251124` is rejected, even though Claude Fable 5 accepts it with its beta header.

Declare the `computer_toolset_20260801` toolset in its place. Swapping the type isn't the whole job, because your agent loop also has to be updated for the toolset.

Teams moving from Claude Mythos 5 to Claude Mythos 5.2 face the same change, with the same Amazon Bedrock exception.